**Artifact visibility before sign-off**

Artifact visibility is a precondition for approving the grading of an eval for a Claude-powered app. Artifacts are input PDFs or images, generated HTML, SVG or plots, and files that the model wrote. A reviewer has to be able to see them before being asked to sign off, since grading can't be approved without reading its raw material. In the `/claude-api build-eval` workflow, the full `report.html` viewer renders artifacts in its Transcripts tab once the `attachments` slots are filled. With the lite report, the artifact paths are named in the handover message.